A hiring coordinator at a logistics firm has a warehouse supervisor opening and a pile of applicants. He would rather describe what he wants in ordinary sentences than click through forms to look people up, enter new ones and line them up against the vacancy.

The Manatal plugin for Claude, listed in the Claude marketplace, is built for that way of working. According to its listing, it lets a user search for candidates and add them, create jobs and review them, and match candidates to open roles, and all of it is done in plain language. So the coordinator can add the plugin to Claude and phrase each step as a request: find candidates, add a new applicant, create the supervisor job, review it, and match candidates to that open role.